Per-request values are inputs that differ on every call, and in the prefix of a Claude API prompt they defeat prompt caching each time, because the cache matches exact prefix bytes. Two families are worth a grep. Clock calls in the system prompt include `datetime.now()` and `time.time()` in Python and `Date.now()` in JavaScript. Identifiers early in the content include `uuid4()`, `crypto.randomUUID()` and request IDs.

```python
system = f"Current time: {datetime.now()}\n{instructions}"  # prefix changes every request
```